"Comparability is king" is one of the key principles of the comps-analysis skill in Anthropic's financial-services repository. A comp is a peer company used for comparison, and the principle says it is "Better to exclude than force a bad comp". The first two items of the skill's output checklist are related: before delivering the analysis, Claude verifies that all companies are truly comparable and that the data comes from consistent time periods.